`content_too_large` is the error code that the Claude API's web fetch tool returns when a fetched PDF would push the request past the PDF page or size limits. The error is carried in the `web_fetch_tool_result` block. PDFs and images already in the conversation count toward those limits, so removing them can let the fetch succeed.

```json
{
  "type": "web_fetch_tool_result",
  "tool_use_id": "srvtoolu_a93jad",
  "content": {
    "type": "web_fetch_tool_result_error",
    "error_code": "content_too_large"
  }
}
```